The crm-autopilot skill in Anthropic's Small Business plugin tells Claude to maintain the lightweight CRM, built for owners who have no CRM, identically to its HubSpot path: "Same modes, same approval gates, same rules." Claude logs activity from email, calendar and transcripts, and updates the Last contact and Last activity fields automatically. It drafts follow-ups on quiet deals and keeps the queue of deals needing a next step current. Field changes are proposed, and a deal's stage or value is never written without approval.